The Anthropic SDK for Ruby is installed by adding it to the application's Gemfile, the file that lists the gems a Ruby application depends on. The entry names the `anthropic` gem and gives a version constraint, here `~> 2.25.0`:

```ruby
gem "anthropic", "~> 2.25.0"
```

The SDK provides access to the Claude API, and the application must run on Ruby 3.2.0 or later to use it.